`issuer` is an attribute of `bootstrapOidc`, the Claude Desktop on 3P key that names the OpenID Connect provider for the bootstrap sign-in. Its value is the identity provider's discovery URL with `/.well-known/openid-configuration` left off. The trailing slash follows the provider's discovery document: if the `issuer` value in that document ends with a slash, the configured value must end with one too. In this placeholder example, the document's issuer ends with a slash.

```json
{ "clientId": "example-client-id", "issuer": "https://idp.example.com/tenant/" }
```